An astronomy club's image-archive assistant occasionally posts an empty batch of tool results, because its loop trusts the stop label without looking at what the reply contains.

Anthropic's orchestration mode example (Claude API, Python, `claude-opus-5-6`) checks both. After appending the assistant content to `messages`, it runs this inside `for _ in range(MAX_MAIN_TURNS)`:

```python
if response.stop_reason == "pause_turn":
    continue
calls = any(block.type == "tool_use" for block in response.content)
if response.stop_reason not in ("tool_use", "max_tokens") or not calls:
    text = "".join(
        block.text for block in response.content if block.type == "text"
    )
    return text
```

A `pause_turn` stop is tested first and simply repeats the request. Tool handling follows only when the stop reason is `tool_use` or `max_tokens` and at least one `tool_use` block exists. Every other reply ends the turn with its joined text. If the iteration cap is reached, the loop returns "(hit the main loop turn limit before finishing)".